**I keep bouncing between my terminal and the Datadog web app while I code with Claude Code. Is there any way to reach Datadog from inside Claude Code, and would I have to wire up the connection myself?**

There is a Datadog plugin in the Claude plugin marketplace on claude.com that lets you use Datadog directly in Claude Code. It works through a Datadog MCP server, the server component that Claude Code talks to in order to reach Datadog. That server comes preconfigured as part of the plugin, so you are not defining the server setup from scratch. Keep in mind that the marketplace listing marks the Datadog plugin as being in preview.